**Can I ask Claude to reflect after each tool result?**

*Adaptive thinking is on in my agent, which runs `claude-opus-5-6`. I'd like it to look at what a lookup returned before firing off the next one. Where do I say that?*

Put the request in the system prompt. With adaptive thinking enabled in the Claude Messages API, the `system` parameter can ask Claude to reflect before it acts. Anthropic's inventory-agent tutorial uses this wording in Python:

```python
SYSTEM = (
    "After each tool result, reflect on what it shows and "
    "plan your next step before you act."
)
```

Send it as `system=SYSTEM` in `client.messages.create`, together with `thinking={"type": "adaptive", "display": "summarized"}` and your `tools` list. The instruction is a prompt and doesn't guarantee a thinking block, because `claude-opus-5-6` can skip thinking when the next step is obvious.